Inference calls on Claude Platform on AWS aren't logged in AWS CloudTrail until you configure it to log them, and doing so costs extra in CloudTrail charges. The same applies to operations on batches, files, skills, models, user profiles, usage and cost reports, and Claude Managed Agents apart from vaults and webhooks. All of them need that explicit setup because they are classified as Data events.